**Q: So Limble and Onshape have official MCP servers from their vendors, but Claude for Manufacturing still doesn't count them as supported connectors. Have I got that right?**

You have. Because their vendors publish MCP servers, Limble CMMS and Onshape are Tier 1 in reach on the plugin's access ladder. They are not among the four supported connectors, which are Microsoft 365, Oracle NetSuite, Infor M3 and Autodesk Fusion. Step 12 of the `onboarding` skill reports them as an option, and their setup details are not steps for `onboarding` to quote. Those details are what the `custom-connector` skill works from, and that skill adds one of these servers when the plant chooses.